`code-standards`, the sample skill in the fictional `code-quality` plugin of plugin-dev's plugin-structure skill (anthropics/claude-plugins-official), names five required practices for error handling. Code must never swallow errors silently and must always log errors with context. It should use specific error types and provide actionable error messages. Resources are to be cleaned up in finally blocks.